A student pastes an access token into his server configuration for Claude Code. The token looks identical to the one in his account page, yet `claude mcp list` prints a warning:

```
Leading or trailing whitespace in: headers.Authorization
```

This is Claude Code's hidden whitespace check for MCP (Model Context Protocol) configuration values. The stray characters often come from pasting a token with a trailing newline. Claude Code checks `command`, `url`, each `args` entry, and both the values and key names under `env` and `headers`. The warning appears in `claude mcp list` output and in `/mcp`, and it names the affected fields without echoing their values.

Claude Code doesn't trim anything and uses the values exactly as written, so the token still carries the extra character. He has to edit the configuration and delete the whitespace from the `Authorization` header himself.